**My tunnel got a new URL, so I updated the webhook address in the MCP Inspector. Existing event subscriptions follow it automatically, don't they?**

They don't. Changing the public address in the MCP Inspector web client does not move existing subscriptions, so unsubscribe and subscribe again.

When you do, choose **Use the Inspector's receiver** in the Events tab's subscribe form, which fills in the callback once a public address is set. Until an address is set, the form shows **Set a public address…** instead. The address is the public `https` URL of a tunnel to the UI port, given with `--webhook-public-address`, `MCP_WEBHOOK_PUBLIC_ADDRESS` or **Client Settings → Webhook receiver (Events)**. Keep the tunnel's hostname out of `MCP_INSPECTOR_ALLOWED_HOSTS` and `ALLOWED_ORIGINS`, and avoid `--dev` behind it.